**Refresh token rotation in signing in with Claude**

Rotation means that every refresh response contains a new `refresh_token` which takes over from the one that was sent. Signing in with Claude, currently a Beta Service, allows no grace period: the previous token stops working. Apps should therefore send one refresh at a time. After a response has replaced a token, presenting the old value again might also end the app's newest tokens.